Prompt caching on the Claude Platform has a per-model floor, the minimum cacheable prompt length, and a prompt below that floor is not cached. The floor is 4,096 tokens for Claude Haiku 4.5 and 512 tokens for Claude Haiku 5.5. Anthropic saw the effect in its October 7, 2026 run of 79 scripted Claude Managed Agents tasks: Claude Haiku 4.5 left 80% of its requests uncached, and every one of those requests carried a prompt of about 4,100 tokens or fewer.